**Route B of Binder Gauntlet has no wrapper script**

Binder Gauntlet's Route B, which submits each GPU step of binder design as a cluster batch job, comes without a wrapper script, and the omission is deliberate. Its cluster README in anthropics/life-sciences gives the reasoning. A platform team already has its own conventions for GPU jobs. A Claude Code session that calls `kubectl` and `sbatch` directly, while following the rules that the README sets out, adapts to those conventions faster than a tool written by the authors would.